**Plugin usage counts from the Analytics API**

*Q: Any API for plugin adoption numbers? Ideally by team.*

On the Enterprise plan, the Analytics API has an endpoint for it:

```
GET /v1/organizations/analytics/plugins
```

The response gives install counts and invocation counts for each plugin on each day, covering both Claude Code and Cowork. For a team view, group the counts by RBAC (role-based access control) group; grouping by individual user is also supported.

Expect one row that doesn't correspond to a single plugin. Any plugin activity that reaches Anthropic without a plugin name is combined into one aggregate row labeled `third-party`, so that activity won't be broken out by plugin in the results.